The **Usage** tab in the Claude for Government web portal shows how much of their Claude allowance a user has consumed and when it resets. Anyone with a Claude for Government account reaches it by signing in to the portal in a browser and opening the tab. Claude Desktop 4.23118.0 or later offers the same check at **Settings > Usage**. There, under the heading **Your usage limits**, the item labeled **Current session** is the 5-hour window and the item labeled **Weekly limit · All models** is the 7-day window.